**Q: My manager heard that moving from Haiku 4.5 to Haiku 5.5 cuts per-token rates by 90%. True across the board?**

That holds for prompts up to 100,000 tokens, where Claude Haiku 5.5's rates are one-tenth of Claude Haiku 4.5's. For prompts over 100,000 tokens, they are half.

The baseline, Claude Haiku 4.5, costs $1 for base input, $5 for output, $1.25 for 5-minute cache writes, $2 for 1-hour cache writes and $0.10 for cache hits and refreshes, each in USD per MTok (million tokens).

Against that, Claude Haiku 5.5 charges $0.10 input and $0.50 output in the shorter tier, and $0.50 input and $2.50 output in the longer one, with prompt cache rates in the same proportions. These are per-token comparisons. Claude 4.7 and later models use a newer tokenizer that produces approximately 30% more tokens for the same text.